Exactly 1000 entries come back every time Priya exports a long research session, and the last hours of work are missing. Her team compares supplier catalogs with an agent in a Managed Agents session on Amazon Bedrock. She considers asking for 5000 entries at once.

A larger number is not available. In the beta List Events endpoint, `limit` sets the maximum results per page, and both its default and its maximum are 1000. The rest of the history is reached through pagination. The `page` query parameter takes a cursor copied from a previous response's `next_page`:

```http
GET /anthropic/v1/sessions/{session_id}/events?limit=1000&page={next_page}
```

The cursor is opaque, so Priya passes it along unchanged and does not build it from a page number. A smaller `limit`, such as 50, suits a preview screen.